# Code review: an MCP client's retry after `input_required`

The client under review implements the ephemeral tool workflow of Model Context Protocol SEP-2322 (Multi Round-Trip Requests, created 2026-02-03; Final, with the current specification authoritative). In that workflow a server answers a tool call with `input_required`, and the client retries with the user's answers.

The test drives an Azure DevOps `update_work_item` tool. The server's reply to id 2 held an `inputRequests` entry keyed `duplicate_of`, whose `requestedSchema` requires a number `duplicateOfId`, plus a `requestState` string. The client then sent:

```json
{
  "jsonrpc": "2.0",
  "id": 2,
  "method": "tools/call",
  "params": {
    "name": "update_work_item",
    "arguments": {
      "workItemId": 4522,
      "fields": { "System.State": "Resolved" }
    },
    "inputResponses": {
      "duplicateOfId": { "duplicateOfId": 4301 }
    }
  }
}
```

**Reused id.** A retry is an independent request, and its id MUST differ. Repeating `name` and `arguments` is right.

**Wrong key.** Entries in `inputResponses` take the key of the matching `inputRequests` entry, here `duplicate_of`, not the schema's property name.

**Missing wrapper.** An accepted answer has `"action": "accept"`, with the schema-conforming values under `content`.

**Dropped state.** Leaving out `requestState` was correct one round earlier: the server's first response had none, since the re-sent arguments were all the context that existed. Now the server has encoded the earlier resolution there so that whichever instance takes the retry can read it. The client must return it as an opaque value.

The corrected request carries only the new answer and the echoed state:

```json
{
  "jsonrpc": "2.0",
  "id": 3,
  "method": "tools/call",
  "params": {
    "name": "update_work_item",
    "arguments": {
      "workItemId": 4522,
      "fields": { "System.State": "Resolved" }
    },
    "inputResponses": {
      "duplicate_of": {
        "action": "accept",
        "content": { "duplicateOfId": 4301 }
      }
    },
    "requestState": "eyJyZXNvbHV0aW9uIjoiRHVwbGljYXRlIn0..."
  }
}
```